A developer for an IT help desk wants employees to see a small result after asking Claude to file a ticket: the ticket number, its status and a button to add a note. His current version opens a large view for those three items, which pulls people away from what they were discussing.

The better fit is an inline card, one of the display modes for MCP Apps, which are interactive interfaces that appear within Claude's conversational flow. An inline card is a compact component embedded directly in the conversation, and it should stay focused. It suits status updates and confirmations, simple data displays or selections, brief summaries with optional expansion, and quick actions that continue the conversation. A ticket confirmation with one follow-up action matches the first and last of those uses.